The memory shared by Claude chat and Claude Cowork was illustrated by Anthropic on August 25, 2026 with several work examples. In one, a user explains once in chat how their team defines its metrics, and every quarterly business review deck that Cowork builds afterward uses those definitions with no rebriefing. In another, Cowork drafts an update for the user's manager already knowing who she is and how she likes updates written.